To let tool calls in Claude Managed Agents pause for approval, set the agent toolset's permission policy to `auto`. From version 1.72.0 onward, the Anthropic Go SDK expresses this as a default on the toolset: `DefaultConfig` holds `PermissionPolicy`, a union whose `OfAuto` variant points to `anthropic.BetaManagedAgentsAutoPolicyParam{}`. The resulting toolset goes into the agent's `Tools` for `client.Beta.Agents.New`.

```go
toolset := &anthropic.BetaManagedAgentsAgentToolset20260401Params{
    DefaultConfig: anthropic.BetaManagedAgentsAgentToolsetDefaultConfigParams{
        PermissionPolicy: anthropic.BetaManagedAgentsAgentToolsetDefaultConfigParamsPermissionPolicyUnion{
            OfAuto: &anthropic.BetaManagedAgentsAutoPolicyParam{},
        },
    },
}
```